Priya built a Claude Code slash command for tidying her own release notes, and it has run well on her laptop for months. A colleague suggests publishing it so that strangers can install it, and she wonders whether it is ready as it stands.

The command-development skill in the plugin-dev plugin, kept in the GitHub repository anthropics/claude-plugins-official, has a reference file for this situation: `marketplace-considerations.md`. It gives guidelines for commands designed for distribution through marketplaces. According to the reference, such commands need additional consideration beyond personal-use commands for three reasons. They must work across environments, they must handle diverse use cases, and they must provide an excellent experience for unknown users. Priya can review her command against each point: other machines, other ways of using it, and people she has never met.